A volunteer developer named Hana maintains the sign-up site for a community food bank. This week she has to change a table, track down a bug, refresh her frontend's type definitions and ship a function, all on Supabase, and she wonders how much of that she can do from Claude Code.

Each job matches a key feature of the Supabase plugin for Claude Code. Table design with migration tracking covers the table change. Log retrieval for debugging helps with the bug, and SQL query execution lets her look at the data involved. TypeScript type generation builds the type definitions from her database schema. Edge Function deployment ships the function. The plugin also handles project creation and management, which applies if Hana later sets up a second Supabase project for another food bank.